**Can I resend my unchanged Claude prompt with the 1-hour duration to stretch an existing 5-minute cache entry to an hour?**

That trick does not work. Anthropic tested it on the Messages API with Claude Fable 5.1, Claude Opus 5.5, Claude Sonnet 5.5 and Claude Haiku 5.5, with no tools, adaptive thinking and `high` effort. In a conversation whose prompt cache entries were written at 5 minutes, a 1-hour request that added no new content read those entries in all 31 trials. The read left them short-lived, though. When the same request was sent 8 minutes later, it read nothing from the cache, 12 times out of 12.